**Access response and deletion response compared**

The dsar-response skill in Anthropic's claude-for-legal privacy-legal plugin supplies two templates for the substantive letter that answers a Data Subject Access Request (DSAR): one for a person who asks for a copy of their data, and one for a person who asks to have it deleted.

| | Access response | Deletion response |
|---|---|---|
| Subject line | Your Data Access Request — [Company] — [date] | Your Deletion Request — [Company] — [date] |
| Main table | "What we found": category, source, purpose, retained until | "What we deleted": category, system, deleted on |
| What the requester does not get | "Data we did not include" | "What we retained and why": category, reason, retained until |
| Third-party processors | Named as those with whom data is shared | Named as those instructed to delete the data from their systems |

The access letter alone attaches the data, together with a secure delivery note such as a password-protected archive or a secure link with expiry. It also tells the requester of other rights they may use, such as deletion, correction or portability.

Each template accounts for its gaps in its own way. In the access letter, every withheld category is paired with an exemption and a reason; the template's example reads "internal security logs — disclosure would compromise security measures". The same part of the letter notes where data about other individuals has been redacted from support correspondence.

In the deletion letter, every category that survives is paired with a reason and an end date. The template gives two sample rows. Transaction records are kept under a legal obligation (tax record retention), and the law is cited. Backup snapshots are kept until they are deleted on the next rotation.